**Our Terraform config only manages Anthropic workspaces and their members today. Will an Admin API key do, and will it still do once we add service accounts?**

It covers today's configuration but not the planned one. Among the main organization types in the Anthropic Terraform provider (beta) on the Claude API, an Admin API key handles three: `anthropic_workspace`, `anthropic_workspace_member` and `anthropic_external_key`.

It leaves out `anthropic_service_account`, `anthropic_workspace_service_account`, `anthropic_federation_issuer`, `anthropic_federation_rule` and `anthropic_federation_rule_workspace`. For those, use a credential with the `org:admin` scope: an organization admin's `ant auth login` with `--scope org:admin` at a terminal, or an `org:admin` federation rule in a pipeline.

API keys are the last resort for this provider anyway, so moving to one of those now is reasonable. If you keep the key, leave it out of the provider block.